A data engineer named Tomás runs a text diff between transcript entries as his agent produced them and the copies in his database. The diff is full of noise, because the fields keep changing position. He wants the stored text to stay exactly as it was written.

His project uses a copy of `PostgresSessionStore`, the Postgres reference session store adapter for the Claude Agent SDK for Python. Its table, `claude_session_store`, declares the `entry` column as `jsonb`, a type that reorders object keys on read-back. For byte-stable storage, the fix is to switch that column to `json`, which preserves text as-is, or to `text`. The SDK itself does not need this change, because it never byte-compares stored entries and accepts deep-equal results from `load()`. The switch serves needs like Tomás's, and he makes it in his own copy, since the adapter is reference code and is not packaged.